Claude in Chat can't edit a saved skill itself in Claude Desktop for Claude for Government. A skill is a set of instructions that Claude loads when a task matches it. To change your own skill in Chat, ask Claude for a new version and then apply that version. For a skill that your administrators delivered, the way to get a change is to ask the administrators.